A site reliability engineer ships a Claude Code plugin whose settings file is optional. Some installations will have it and some will not, and he wants his slash command to cope with either case.

The plugin-dev command-development reference in anthropics/claude-plugins-official recommends checking that a plugin file exists before loading it:

```markdown
---
description: Use plugin config if exists
allowed-tools: Bash(test:*), Read
---

!`test -f ${CLAUDE_PLUGIN_ROOT}/config.json && echo "exists" || echo "missing"`

If config exists, load it: @${CLAUDE_PLUGIN_ROOT}/config.json
Otherwise, use defaults...
```

The frontmatter allows the `test` command through `Bash(test:*)` along with `Read`. The `!` line runs bash and prints "exists" or "missing" for `config.json` in the plugin directory, whose absolute path `${CLAUDE_PLUGIN_ROOT}` supplies. The instructions below it load the config through an `@` file reference when it is present and fall back to defaults when it is not.